Logo Generator is a plugin listed in the Claude marketplace, where it is described as a "brand mark studio." A user supplies a brand name and a palette, and the plugin draws a vector symbol and a wordmark from those two inputs. A wordmark is the brand's name set as a designed piece of lettering. The results are saved in the user's MegaScenes library.